After selecting an object in a Claude Docs doc, a keyboard user may want to get to that object's own controls. A single key press does this: Enter on Windows, or Return on Mac. The shortcut is given for docs you can edit, so edit access to the doc is part of the condition for using it.